**Splitting the monthly bill by product**

Beatriz, a finance analyst, asks her engineering partner how much the research group spends on Claude Science and how much goes to Claude Meetings. Their Ruby reporting job has been pulling totals and dividing them up by hand in a spreadsheet.

The usage and cost reports have a product filter that can do this. In the Anthropic Ruby SDK, version 2.21.0 (2026-12-14) added Claude Meetings to that filter, and version 2.23.0 (2026-12-18) added Claude Science. To cover both products, the engineer upgrades to 2.23.0 or later and runs the report once per product filter value.

Version 2.21.0 also added chat and session tags to the usage and cost reports, which gives Beatriz's job tag information for chats and sessions in the same reports.